Platform support in the Rust SDK for Claude went beyond the Claude API from its first public beta on December 16, 2026. The SDK also worked with Amazon Bedrock, Claude Platform on AWS, and Microsoft Foundry. For Claude Models on Google Cloud, it supported both versions, the Anthropic managed one and the Google managed one.